**If our Owner turns on Google Drive and Gmail for Claude, does that make them okay for patient records under our HIPAA setup?**

Turning them on makes them usable but leaves them uncovered. In a Claude Enterprise organization with the HIPAA configuration applied to Claude Code (local mode) and Cowork (local mode), connectors link Claude to other tools. They include Google Drive, Gmail, Google Calendar, and custom connectors, and each one is off until an Owner enables it in Organization settings > Connectors. The built-in GitHub integration is off until enabled in the same place. Anthropic's Business Associate Agreement (BAA) covers none of them, even after an Owner turns them on, so protected health information (PHI) must be kept out.